The minimal request skeleton of the Anthropic C# SDK serves as the base for a Claude API feature even when a type name is unknown. Put it in `Program.cs`, fill in the feature-specific fields with names that follow the SDK's namespace naming pattern (for example, `BetaTool*` classes in `Anthropic.Models.Beta.Messages`), and correct them from compiler output. Iterating this way beats researching names first through reflection or XML-doc inspection.

```csharp
var message = await client.Messages.Create(new MessageCreateParams
{
    Model = "claude-opus-5-6",
    MaxTokens = 1024,
    Messages = [ new UserMessageParam { Content = "Hello, Claude" } ],
    // feature-specific fields go here
});
```